"How do we compare with organizations our size?" a board chair asks, and the executive director has no money for outside advisers to find out. Scott Burns, President and CEO of Montgomery County Food Bank in Texas, handled this with Claude, as Anthropic's case study describes. He downloaded Form 990 filings, the financial statements nonprofits publish, from local peers and similarly sized food banks across the country. Claude compared government funding against donor funding, pounds distributed, meals and fundraising efficiency, which gave the board a view beyond year-over-year growth. Burns said Claude's largest effect so far was work the team would not have attempted before, and this benchmarking was his example, since it would otherwise have required a consulting firm. "We're doing things we wouldn't have done but for Claude," he said.